Pharmacists' purchasing staff upload supplier price charts to a procurement dashboard, and the answers from Claude Fable 5.1 sometimes skip a thin series or misread a small axis label. The developer has been rewording the question, with little change.

The recommended fix is to give Claude Fable 5.1 tools to crop and zoom. On complex visual inputs such as dense charts, the model does its best work when it can go in repeated steps: analyze the image, crop a part of it, and visually verify what it sees. For the dashboard, the developer can run the model as an agent with a container that holds the raw chart images, or add a single tool that returns a chosen region cropped and enlarged. With either one, the model can look closer at the small label before it answers.